A realistic calendar for an organic Facebook Page, one that sets out themes, timing hypotheses, owners and dependencies, is the output of a skill in the Claude marketplace plugin Facebook Posts Skills - Automations.app. The skill that plans it is called facebook-post-content-calendar. Its listing gives a limit on use: the calendar is for organic Page posts alone, and the skill does not handle Ads, Reels or publishing.